**python-dotenv for loading a Claude API key in Python**

The `python-dotenv` package lets a Python script read a Claude API key from a local `.env` file. Create `.env` in the project directory, add it to the source control ignore file (`.gitignore` for git), and put the key in it:

```
ANTHROPIC_API_KEY=your-api-key-here
```

Install the package:

```
pip install python-dotenv
```

Then load the key in the script:

```python
from dotenv import load_dotenv
import os

load_dotenv()
my_api_key = os.getenv("ANTHROPIC_API_KEY")
```

This approach suits local storage; cloud environments should prefer encrypted secret storage.